**Q: A code reviewer asked why our summarization call to Claude carries an extra dated header when our ordinary chat calls never did. What should I tell her?**

Tell her it's a beta header. On Claude Platform, beta headers give access to experimental features and new model capabilities before they become part of the standard API. Your summarization call uses on-demand compaction, a Messages API feature in which the application sends the `compaction` parameter and gets a summary back instead of a reply. The feature is in beta on select models, so it needs `compact-2026-09-04`. Mention one consequence for those ordinary chat calls as well: once a request carries the signed `compaction` block at the start of `messages`, it needs the same header.